After downloading a file that Claude generated in a chat, a developer compares two checksums as text: one from the file's details and one from the download's response headers. The strings look nothing alike, and he suspects corruption.

The two values in the Claude Compliance API differ in encoding and in what they cover. The `md5` field from `GET /v1/compliance/apps/chats/generated-files/{claude_gen_file_id}` is a lowercase hex MD5 of the stored file, and it is null when no stored hash is available. The sibling `/content` endpoint, which delivers the bytes, sets a `Content-MD5` header that is base64 per RFC 1864 and is computed over the exact bytes served.

To verify the download, he computes the MD5 of the bytes he received, encodes it in base64 and compares it with `Content-MD5`.